# Code review: reading and replaying MCP tool images in Python

This change uses the Anthropic Python SDK and the MCP connector (beta), which lets the Claude Messages API call tools on remote Model Context Protocol servers. The variable `response` comes from a `claude-opus-5-6` request sent with `betas=["mcp-client-2026-11-21"]`. The variables `messages`, `mcp_servers`, and `tools` hold that request's values.

```python
result = response.content[0]
chart = result.content[1]

follow_up = client.beta.messages.create(
    model="claude-opus-5-6",
    max_tokens=4096,
    messages=messages + [
        {"role": "assistant", "content": response.content},
        {"role": "user", "content": "Which quarter was highest?"},
    ],
    mcp_servers=mcp_servers,
    tools=tools,
    betas=["mcp-client-2026-09-15"],
)
```

**Position of the result.** `content[0]` may be an `mcp_tool_listing` block, the recorded list of a server's tools. The tool's output lives in an `mcp_tool_result` block, which should be selected by `type`.

**Type of the inner block.** An image arrives as an `image` block whose `source` has `"type": "base64"`, a `media_type` such as `image/png`, and `data`. If the API leaves the image out, the response still continues, and a `text` block fills that slot for the developer and for Claude. Matching on that text is unsafe because the wording can change. Filter this way:

```python
images = [
    item
    for block in response.content
    if block.type == "mcp_tool_result"
    for item in block.content
    if item.type == "image"
]
```

**Header on the follow-up.** Replaying the assistant message unchanged is correct, but the header is wrong. A request with an image inside an `mcp_tool_result` block gets a 400 error under any other `mcp-client` header, including `mcp-client-2026-09-15`. Change the line to `betas=["mcp-client-2026-11-21"]`.

**Long conversations.** The replayed chart counts toward the follow-up request's image limits, as does each tool image sent back on later turns.